One of a cleaning company's crew members clocked in on Monday morning and forgot to clock out. The owner knows she usually works about eight hours and wonders whether a typical day will be filled in for her.

The payroll-prep skill in Anthropic's Small Business plugin rules out that guess. When a timesheet row has an in time and no out time, Claude records the hours as unknown, not estimated. This is one of the rules the skill sets to keep the per-person, per-day timesheet honest.

The gap can be closed by the owner. When payroll runs through Gusto, a missing punch that the owner fills in is written with the `record_time` tool, using only times the owner has stated, and those times are shown first.